A risk manager at an investment firm pictures a bad case: a general partner (GP) sends a valuation package containing content nobody has vetted. He wants to know what the component that opens the file is able to do, and what it passes along afterward.

In the Valuation Reviewer managed-agent template from Anthropic's anthropics/financial-services repository, that component is the `package-reader` tier. It is the one tier of three that touches the GP documents, which the template treats as untrusted. Its tools are `Read` and `Grep` only. It has no connectors, and it lacks the `Write` and `Edit` tools held by the `publisher` tier.

Its output is restricted as well. `package-reader` returns length-capped, schema-validated JSON, meaning the result has a limit on its length and is checked against a schema.